Whether Claude queries the Learning Commons Knowledge Graph while planning a lesson depends on one condition: are the graph's tools connected? If so, calling them is required, and failing to do it counts as a critical failure. If not, Claude follows the fallback described in Step 2 of SKILL.md. The per-subject call sequences for the connected case are written in `plugin/skills/k12-lesson-plan-creation/references/learning-commons-kg.md`, part of the `k12-lesson-plan-creation` skill in anthropics/k12-teacher-skills on GitHub.